Three namespaces hold the sandboxes for a furniture maker's design-review agents, one per environment. Sessions have finished ahead of an upgrade of self-hosted Claude Managed Agents on Kubernetes, and the engineer needs the sandboxes gone in all three.

The component to stop first is the dispatcher, which manages sandboxes. Scale it to zero, wait for its running pods to be deleted, and then delete the sandbox pods:

```bash
kubectl -n cma scale deployment cma-dispatcher --replicas=0
kubectl -n cma wait --for=delete pod -l anthropic.com/role=dispatcher \
  --field-selector=status.phase=Running --timeout=2m
kubectl -n cma delete pod -l anthropic.com/role=sandbox
```

Run the three commands once for each environment, changing only the namespace after `-n`. Keep the servers running until every environment is done, since sandboxes stopped without a server lose memory store files that they haven't saved.